**Q: My `pptxgenjs` chart looks plain and dated. Which options should I set?**

Anthropic's `pptx` skill (anthropics/skills) notes that default `pptxgenjs` charts render bare, with no title, no data labels and a dated palette. To add what is missing, set `showTitle` together with `title`, set `showValue: true` with a `dataLabelPosition`, and fill `chartColors: [...]` from your own palette.

The skill then recommends quieting the frame around the data:

- Color the axis labels with `catAxisLabelColor` and `valAxisLabelColor`.
- Style the value gridlines with `valGridLine: { color, size }`.
- Remove the category gridlines with `catGridLine: { style: "none" }`.
- Hide the legend with `showLegend: false` when the chart has a single series.